The CLAUDE.md file of the Slack × Claude Managed Agents quickstart (`managed-agents/slack` in anthropics/claude-quickstarts) sets a condition on extensions: Claude offers them only after the base bridge works. At that point Claude asks the user which ones they want, if any. Six are listed: a GitHub repo mount, MCP tools, outcomes, multiagent, a memory store, and custom tools.